**Plugin skills and MCP skills in Claude Code**

A plugin skill ships inside a Claude Code plugin, and an MCP skill is served by a Model Context Protocol (MCP) server. Publishers who offer both a plugin and a server choose between them by content. A skill that is identical for every user belongs in the plugin, though people who connect to the server must also have the plugin to receive it. A skill whose content varies with the user's account on the publisher's service, for instance by organization, role, or settings, belongs on the MCP server.